**Q: I've been posting my token request to the MCP server, since that's what I want access to. Why is that wrong?**

The token request belongs to the authorization server. In the example authorization flow of the Model Context Protocol (MCP) specification, version 2026-07-28, the MCP server is the resource server, and a separate authorization server issues access tokens.

Timing matters as well. The client first retrieves the authorization server metadata from the authorization server's discovery endpoints. After that, the OAuth 2.1 authorization flow takes place between the client and the authorization server. The client then sends its token request to the authorization server and receives an access token in reply. The MCP server takes part again when the client sends an MCP request with that token.